The case-by-case table comes second on a hillclimb results page beyond `report.html`, after the variant rows. In a hillclimb, variants are versions of a Claude app scored against an eval. This table gives each eval case one row, sets every variant's score side by side, and marks rises and falls. It is either sortable or grouped by `tags[0]`, the first tag on a case, and grouping adds a mean for each group.